**Automatically installed and optional plugins in Claude for Government**

Administrator-provided plugins in Claude Desktop for Claude for Government arrive in two ways. A plugin that administrators set to install automatically is already installed, so the user has no installation step to perform. A plugin they offer as a choice stays available until the user installs it. When a plugin the user expects is missing, the person to ask is the organization's owner.